Packaging, testing and language settings each had their own configuration when the email-agent demo in the anthropics/claude-agent-sdk-demos repository was released on 2025-08-01. The package was configured for npm, Jest was set up as the testing framework, and TypeScript received a configuration as well. Version 1.0.0 grouped these three items as its build system.